# How to find and render a tool's MCP Apps UI resource with the TypeScript Agent SDK

A Model Context Protocol (MCP) server can attach an MCP Apps UI resource to one of its tools. The resource has a `ui://` URI, and your application is responsible for fetching and rendering it. These steps need Agent SDK v0.3.280 or later.

**1. Confirm that the metadata is being sent.** Read the `capabilities` array on the `system` message whose subtype is `init`. Tool `_meta` is present only if the array lists `mcp_tool_ui_meta_v1`. You don't enable this capability yourself.

**2. Locate the tool.** The `McpServerStatus` type reports a server's `name` and `status` (`"connected"`, `"failed"`, `"needs-auth"`, `"pending"` or `"disabled"`). Its `tools` array is optional, as are `serverInfo`, `error`, `config`, `scope` and `source`. Every tool entry has a `name`, while `description`, `annotations` (`readOnly`, `destructive`, `openWorld`) and `_meta` may be missing.

**3. Read both spellings of the URI.** Of the `_meta` that the server declared, Claude Code forwards the `ui` object and the `ui/resourceUri` string and withholds the rest. `ui/resourceUri` is an older top-level spelling of `ui.resourceUri`, and either one can hold the URI.

```typescript
function uiResourceUri(meta?: Record<string, unknown>): string | undefined {
  const ui = meta?.ui as { resourceUri?: unknown } | undefined;
  const uri = ui?.resourceUri ?? meta?.["ui/resourceUri"];
  return typeof uri === "string" ? uri : undefined;
}
```

Pass a tool entry's `_meta` to this function. It returns `undefined` when the entry has no `_meta` or when neither key holds a URI.

**4. Fetch and display.** Fetch the URI with `readMcpResource()`, then render the resource in your application.